Claude's prompt caching can reduce response times by up to 85% in Hebbia's document analysis, according to Anthropic's case study of that knowledge work platform. The condition behind the figure is repeated input: 95% of tokens are repeated across document analysis. Product Manager Divya Mehta described the pattern in Hebbia's document processing this way: "the prompt is a handful of tokens, but the document is exactly the same every single time."